Tap mode in Claude Code voice dictation starts a recording with one tap of `Space` and sends with a second tap, but the first tap records only under certain conditions. When the prompt already holds text and you aren't resuming a recording that stopped by itself, `Space` simply types a space. Send or clear the prompt, then tap. If `Space` types a space into a prompt that is already empty, run `/voice tap` to turn tap mode on.